**Q: How do I connect a Claude apps gateway to Microsoft Foundry? Also, we're on Azure Government, so where does the endpoint URL go?**

Add an upstream with the `foundry` provider to `gateway.yaml`:

```yaml
upstreams:
  - provider: foundry
    resource: example-foundry
    auth: { use_azure_ad: true }
```

Normally you write no URL at all, since the gateway derives the endpoint from `resource`. The value `example-foundry` becomes `https://example-foundry.services.ai.azure.com`. For sovereign clouds such as Azure Government, add the optional `base_url` field to the upstream, which overrides that derived endpoint. Remember too that Microsoft Foundry uses admin-chosen deployment names, so you also need a `models:` block mapping each canonical model ID to your deployment name.